Who approves a contract above a given dollar threshold, or for a given clause type, is recorded with the escalation chain in a group called People. What counts as a green, yellow or red inbound NDA is set under NDA triage preferences. How fallback positions and escalation triggers behave depends on a risk posture of conservative, middle or aggressive. These settings belong to the practice profile of Anthropic's commercial-legal (Commercial Counsel) plugin in the claude-for-legal repository, the profile that `/commercial-legal:customize` edits.